Rounded image frames or icons set in colored circles can each act as the single repeated element that runs through a slide deck, but a color bar or an accent stripe cannot. The idea is to pick exactly one distinctive element and use it on every slide. This guidance, headed "Commit to a visual motif," is among the design ideas that Anthropic's pptx skill gives Claude for building presentations; the skill lives in the anthropics/skills GitHub repository.